**Q: I'm representing the defendant and want to chart laches and waiver. The tool handles defenses too, not just claims, doesn't it?**

It does. The `/claim-chart` skill in Anthropic's claude-for-legal repository supports mapping affirmative defenses in its civil mode. Its examples are statute of limitations, laches, estoppel, waiver, unclean hands, release, accord and satisfaction, failure to mitigate, comparative fault, contributory negligence and assumption of risk, and the list is open-ended. A defense has its own elements, which the defendant must prove. For some defenses the position differs, and the plaintiff must negate the elements once the defense has been raised.